**Q: Agent too slow on the Claude API. Smaller model first, or something else?**

Fix the agent loop before you change the model. That is the order the Claude Cookbook on latency optimization recommends. The loop is the series of round trips in which the model calls tools and reads their results. Making fewer of those round trips saves time without touching the model's reasoning, and it usually cuts cost too. Prefetching the lookup that every task starts with and returning bigger pages for long results are two ways to do it. A smaller model or a lower effort setting also gains speed, but it trades away some accuracy to get it.